A fashion label's developer wants to catch next season's collection in staff conversations with Claude. His plan has two parts: match product names in text, and run image recognition on attached sketches.

Inference hooks, a Claude Enterprise feature, send frames (request payloads) to the label's AI security server for an allow or deny verdict. Prompt and tool call frames let the server see message text, tool calls and their results, and text extracted from attachments, so the name matching works there. These frames never hold system prompts, raw file bytes or raw image bytes, which rules out image recognition on them.

File checks, in beta, use a separate file frame with the file's metadata and sensitivity labels. That frame holds the whole file only if an Owner turns on **Send file content**, and file checks cover only some uploads on claude.ai.